**`google-auth-library` version in the Vertex SDK?**

TypeScript project, Claude on Google Vertex. After an update my lockfile shows a 10.x `google-auth-library`. Did Anthropic's package change that?

**Answer:** It may well have, depending on the version you came from. Version 0.19.0 of the Anthropic TypeScript Vertex SDK, released on 2026-06-30, bumped its `google-auth-library` dependency to `^10.2.0`. That bump was the only feature listed for the release. If your update moved you from 0.18.0 (2026-06-18) or earlier to 0.19.0, it brought in the `^10.2.0` range, which accepts 10.2.0 and later 10.x versions of the library.